Priya administers her logistics company's Anthropic organization. One team's project has wrapped up, and she wants a particular workload identity federation (WIF) rule to stop applying to that team's workspace. She would like to do it from a script.

The Claude API has a beta endpoint for this job, Remove Federation Rule Workspace. It disables a federation rule for a single workspace, and both the rule and the workspace are named in the path:

```
DELETE /v1/organizations/federation_rules/{federation_rule_id}/workspaces/{workspace_id}
```

Priya fills in the two IDs and sends the request with an OAuth access token that has the `org:admin` scope, because Admin API keys are not accepted here. With an OAuth token she can manage rules whose `oauth_scope` is `workspace:developer` or `workspace:inference`. A rule with another scope may require a Console session.